**Q: I'm about to start the StockPilot workshop from Code with Claude 2026. How does it check whether my changes to the agent actually helped?**

It runs a suite of 12 eval tasks, which are graded test jobs for the inventory agent. StockPilot ("Compose multi-agent systems with Skills and MCP", Workshop W5) lives in the `agent-decomposition/` folder of the anthropics/cwc-workshops repository. Nine of its tasks are numbered R1 through R9, and the other three are F1 through F3. Each is tied to a business outcome, such as whether leadership gets a usable weekly report or whether a top-seller stockout is caught in time. To run all 12 against the original agent:

```bash
uv run evals --agent before
```